**Starting audio and video in a Unity Zoom Video SDK session**

Audio and video each get their own start call in the Unity sample code of the Zoom plugin for Claude, and both calls come after `zoomSdk.JoinSession(sessionName, userName, token)`. They go through helper objects obtained from the SDK object, with audio first and video second:

```csharp
zoomSdk.GetAudioHelper().StartAudio();
zoomSdk.GetVideoHelper().StartVideo();
```

These are the last two statements of the `JoinVideoSession` method in the Unity Session Join Pattern, an example in the plugin's video-sdk skill in the anthropics/knowledge-work-plugins repository.